**Why the price list is the wrong way to rank Claude models**

A per-token price tells you what one unit of text costs. It does not tell you what a finished piece of work costs. On the Claude Platform, tokens spent on an attempt that fails are billed just like tokens spent on one that succeeds, so the useful measure is cost per completed task: total spend divided by the number of tasks that were actually solved. Every candidate belongs in that comparison, including a stronger model run at a lower effort level (effort is the per-request setting that trades cost against intelligence), and the figures should come from your own traffic.

Claude Opus 5.5 and Claude Sonnet 5.5 show how far the two measures can diverge. Every token price for Opus 5.5, cache reads among them, is double the matching price for Sonnet 5.5. A more capable model can reach the answer with less work, however, and that recovers much of the premium. Anthropic ran both on a SWE-bench Pro subset whose scores are not comparable to the public leaderboard. Sonnet 5.5 at `high`, its default, solved 87.6% of tasks at $0.11 per solved task. Opus 5.5 at `low` solved 87.4% at $0.12. A doubled token price became a gap of about 7% per solved task, and the pass rates differed only within run-to-run noise.

The choice of tasks for the comparison matters too. Use the hardest tenth of the workload instead of a typical task, since the tasks a cheaper model fails are the ones that set the bill. Each such failure is charged first for its own tokens, again for the retry, and finally through whatever it costs downstream.